According to `STATES.md`, the state Medicaid scrape checklist in the `anthropics/healthcare` fraud-detection skill, some manuals are not PDFs. Maine's MaineCare Benefits Manual (10-144 CMR Ch.101) has about 55 Chapter II sections, all in DOCX. Arkansas publishes a Section II DOCX file per program, with Sections I and III shared. Montana's roughly 36 manuals are HTML pages that can be enumerated through `sitemap.xml`. Rhode Island mixes versioned PDFs with Physician, Pharmacy and Home Health manuals available only as HTML.